**Q: Say a shopper wants to buy something again from a past order. In the commerce-agents storefront-mcp-server, `add_to_cart` is gated on provenance, so I'd guess items from order history count for that too, not just search results. Correct?**

Correct. In the storefront-mcp-server from anthropics/commerce-agents, `get_orders` is a read tool, and the order items that it returns count as provenance. The two product reads, `search_products` and `get_product_details`, record provenance as well. Provenance is held in a record that belongs to the connection's executor, one per connection, and the cart writes depend on it: `add_to_cart` is provenance-gated, while `update_cart_item` and `remove_from_cart` accept provenance or cart membership. The server's other reads, such as `get_order_status` and `get_cart`, are listed as plain reads.